Wedding photographers hand thousands of images to a sorting agent that runs on Claude Opus 5.6 and calls tools to move files into albums. A photographer types "leave the ceremony shots alone" while it works. The app forwards that sentence as an operator note right after the latest tool results, and the agent sometimes carries on as before.

This matches a known behavior: Claude Opus 5.6 might ignore a mid-conversation system message, a `role: "system"` entry in the Claude API's `messages[]`, when it follows tool results and does not name its source. The remedy is to open the application's text with a line saying where it came from.

```json
{"role": "system", "content": "This app received the following while you were working. Leave the ceremony shots alone."}
```

The message still sits after the conversation history, so the cached prefix is unaffected.